A platform that marks a customer as eligible while holding only the zero data retention (ZDR) terms can find that the customer's Enterprise Frontier Safeguards (EFS) status remains `pending`. That mark also leaves `storage`, one of the features that a customer's approval covers, showing `inactive`. The timing of the mark is therefore the thing to check when a covered feature doesn't activate. When the ZDR-only mark isn't the explanation for the `inactive` value, the question goes to the platform's Anthropic account team, or to Anthropic's sales team if no account team exists.